**Q: Under what circumstances could a container survive a completed pause on a self-hosted Claude Managed Agents server?**

A sandbox can outlast the agent's `paused` status in three cases:

* The sandbox's session is terminated, archived, or deleted.
* The sandbox's worker lost contact with the server.
* Someone force-stopped the sandbox's work item. Code running inside the sandbox is able to do this.

The reason is the scope of the status. `paused` covers only what the server has recorded about the agent's own sessions, so some work can carry on after you see it. Once the status changes, check which containers or pods are still running. A pause can't stop a compromised sandbox, so you might need to stop one yourself.